**Separate history code for plaintext and encrypted advisors?**

*We're moving our advisor from Claude Opus 4.8 to `claude-opus-5-6` for new conversations. The results are now opaque strings. I expect I need a decrypt step or a different way to store turns.*

Neither is needed. Multi-turn handling in the Claude API's advisor tool (beta, header `advisor-tool-2026-03-01`) is identical for every advisor model: send the full assistant content back in later requests, with each `advisor_tool_result` block verbatim.

Claude Opus 4.8 returns the plaintext `advisor_result` variant. `claude-opus-5-6` returns `advisor_redacted_result`, whose advice sits in `encrypted_content`. On the next request the server decrypts that value and renders the advice into the prompt of the executor, the model doing the task. Your code only stores the block and returns it unchanged.